**`defer_loading`: cache benefit and limits**

`defer_loading: true` on a Claude API tool lets tool search load that tool inline. Declaring a tool this way from the first request makes it available mid-conversation without breaking the prompt cache, whereas prepending it to the tools array later is a likely cause of cache invalidation. Two limits apply. The tool search tool itself must never be deferred, and a request in which every tool is deferred fails with `At least one tool must have defer_loading=false`.